**No literal `<` inside embedded JSON**

A page-building script may serialize eval results to JSON and place them in a `<script>` block. On hand-built eval and hillclimb pages in the `claude-api` skill's workflow, that JSON holds no raw less-than sign, and the values are later displayed as text instead of being parsed as HTML. The first requirement is met by the escape sequence `\u003c`:

```js
const json = JSON.stringify(data).replace(/</g, "\\u003c");
```

The second is met by assigning values through `textContent` and avoiding `innerHTML` entirely.